The `GET /v1/organizations/rbac_groups` response in the Claude Enterprise Admin API has three top-level fields: `data`, `has_more` and `next_page`. Every entry in `data` is one group, whose `id` starts with `rbac_group_` and whose `role_ids` start with `rbac_role_`. The other per-group fields are `type`, `name`, `source_type`, `created_at` and `updated_at`.

```json
{
  "data": [
    {
      "type": "rbac_group",
      "id": "rbac_group_01UvWxYzAbCdEfGhIjKlMn",
      "name": "Engineering",
      "source_type": "direct",
      "role_ids": ["rbac_role_01CdEfGhIjKlMnOpQrStUv"],
      "created_at": "2026-03-18T10:01:42Z",
      "updated_at": "2026-05-02T08:55:09Z"
    }
  ],
  "has_more": false,
  "next_page": null
}
```